**Q: Concretely, what can leaders do about scientists who doubt a new AI initiative?**

Anthropic's Enterprise AI Transformation Guide for Life Sciences advises addressing scientific skepticism directly and lists five actions:

1. Acknowledge past technology disappointments rather than ignoring them.
2. Commit to measuring actual impact on scientific workflows, not just technical metrics.
3. Give scientists clear ways to give feedback and shape the rollout.
4. Commit to sunsetting, meaning retiring, applications that don't deliver.
5. Make clear that AI enhances scientific judgment and does not replace it.

The guide aims these steps at scientists, bioinformaticians and regulatory specialists who have seen earlier tools add burden, and it says this kind of honest engagement builds credibility.